Knowing what Claude Code is allowed to do at a given moment takes only a glance at the bottom of the screen, where the status bar always names the active permission mode. Changing it is just as direct. Of the six modes, the four everyday ones (manual, accept edits, plan, and auto) sit in a cycle, and the way to step through that cycle is to press shift-tab.